`storage_verification_failed` is an HTTP 400 error from the Claude API's beta Create Workspace endpoint (`POST /v1/organizations/workspaces`). It means that the External Storage failed verification, and as a result the request changed nothing. `failed_checks` lists what to fix. External Storage is chosen through the `inference_data_privacy` field, which requires `efs-2026-10-01` in the `anthropic-beta` header.